**Q: Does Anthropic publish anything that helps Claude build MCP servers? Where would I look?**

Yes. Anthropic's `mcp-server-dev` plugin exists for that job. It provides skills for designing and building MCP servers that work seamlessly with Claude. You will find it in the `anthropics/claude-plugins-official` repository on GitHub, at `plugins/mcp-server-dev`. The `plugins` folder of that repository holds the internal plugins that Anthropic develops and maintains, while third-party plugins added earlier sit in a separate `external_plugins` folder. The repository is also the `claude-plugins-official` marketplace for Claude Code. The help from `mcp-server-dev` spans both halves of the work: deciding how the server should be designed, and then building it.